**I assumed the AccuWeather plugin for Claude only gives a daily outlook, like "sunny tomorrow." Is that all it covers?**

No, the daily forecast is only one of several things it offers. The AccuWeather® listing in the Claude marketplace says the plugin gives access to Minute-by-Minute® precipitation forecasts, hourly forecasts and daily forecasts, so the time scales run from minutes up to days. It also names severe weather notifications. Someone deciding whether to walk to the shop right now would care about the Minute-by-Minute® precipitation forecast, someone planning an afternoon would look at the hourly forecast, and someone planning the week would use the daily one. All three, plus the severe weather notifications, are part of what AccuWeather® lists for its Claude plugin.